**Silent pauses, 8-second toasts and dead sessions fixed in Claude Code**

An 8-second toast used to be the only sign of a failed connection, and web or mobile clients attached to a Claude Code session saw just a silent pause during compaction. Version 2.1.224 replaced the toast-only notice with a persistent failure indicator carrying details and a reconnect shortcut, and showed clients the compaction progress and the boundary after it. It also passed `/clear` resets on to attached clients and archived the stale server session once compaction or `/resume` produced a fresh one. All of these are changes to Remote Control.